A developer at a logistics company is moving a route-planning agent's handler to a fresh host. The handler receives event notifications over the internet, and she needs to know which credentials to set so it can tell real notifications from forged ones and then pick up work.

For a webhook-triggered self-hosted worker in Claude Managed Agents (beta), the handler host needs three environment variables. `ANTHROPIC_WEBHOOK_SIGNING_KEY` holds the webhook signing key, a value starting with `whsec_`, which the handler uses to verify incoming payloads. `ANTHROPIC_ENVIRONMENT_ID` and `ANTHROPIC_ENVIRONMENT_KEY` hold the environment's ID and key.

```bash
export ANTHROPIC_WEBHOOK_SIGNING_KEY="whsec_..."
```

In the Python SDK, the client authenticates by taking the environment key as `auth_token`:

```python
import os
import anthropic

environment_key = os.environ["ANTHROPIC_ENVIRONMENT_KEY"]
environment_id = os.environ["ANTHROPIC_ENVIRONMENT_ID"]
client = anthropic.AsyncAnthropic(auth_token=environment_key)
```